Gym managers type questions such as "how many members joined in spring?" and a reporting tool built on Claude writes the database query. Its developer has been judging models by eyeballing answers to a handful of invented tricky prompts, which says little about real quality or spend.

A proper cost-versus-quality suite begins in the production logs. Pull a few tasks from them and weight the mix like real traffic, so that common membership counts outnumber rare multi-table questions if that is how managers use the tool. Give each task an outcome check, a test of whether the work succeeded. Here a correct row count fits; in other products it could be tests passing or a ticket closed. Record cost per task beside the score, so that every Claude configuration gets both numbers.